An app built on `claude-sonnet-5-6` can ask for its answers as JSON in a developer-defined shape, and so can one built on `claude-sonnet-5-5`, `claude-sonnet-5` or `claude-sonnet-4-6`. In the Haiku family the same holds for `claude-haiku-4-5-20251001` and `claude-haiku-5-5`. All six accept a JSON schema with the request and reply in line with it, because these are the Sonnet and Haiku models that support structured outputs on Claude Platform.